**We're on Claude Platform on AWS. Do I just point my usual Bearer-token curl at api.anthropic.com to delete External Storage?**

No. Through Claude Platform on AWS, the beta Delete External Storage request goes to a regional AWS host, is signed with SigV4 using your AWS credentials, and carries an `anthropic-workspace-id` header:

```bash
curl https://aws-external-anthropic.$AWS_REGION.api.aws/v1/organizations/external_storage/$EXTERNAL_STORAGE_ID \
    -X DELETE \
    -H 'anthropic-version: 2026-10-21' \
    -H 'anthropic-beta: efs-2026-10-01' \
    --aws-sigv4 "aws:amz:$AWS_REGION:aws-external-anthropic" \
    --user "$AWS_ACCESS_KEY_ID:$AWS_SECRET_ACCESS_KEY" \
    -H "x-amz-security-token: $AWS_SESSION_TOKEN" \
    -H "anthropic-workspace-id: $ANTHROPIC_AWS_WORKSPACE_ID"
```

The path and the two `anthropic-version` and `anthropic-beta` values match the Claude API example. On this platform, storage whose `provider_config.type` is `aws` is identified by its bucket ARN, `arn:<partition>:s3:::<bucket_name>`, so that is the value for `EXTERNAL_STORAGE_ID`.